# Design note: Claude apps gateways for two divisions with different identity providers

**Situation.** One division signs in through Okta and the other through Microsoft Entra ID, which gives the company two OpenID Connect (OIDC) issuers. Developers in both use Claude Code and need a Claude apps gateway.

**Decision.** Run two gateway instances, one for each issuer. Separate instances are how multiple OIDC issuers are served, and each instance is a separate deployment with a config of its own.

**Operations.** A gateway is a single stateless Linux binary that coordinates through Postgres, so both instances use the company's ordinary pipeline for stateless services. Each one stays inside the corporate network. Placement has two requirements per instance: developers must be able to reach it over HTTPS, and it must be able to reach its identity provider. Both are to be handled like any other service that holds a production credential.

**Cost.** A second instance brings no license or per-seat charge, since the gateway has neither: it is part of the `claude` binary. The company pays for the compute that the gateways run on, and inference goes on being paid through the existing commitment.

**Effect on developers.** Claude Code stores a single gateway sign-in per `CLAUDE_CONFIG_DIR` directory. A developer who stays with one division's gateway isn't affected by that. An engineer who transfers between divisions, or who switches from one gateway to the other for a shared project, has to sign in again on switching. The onboarding notes for both divisions should say so.